A holding company has several subsidiaries, each with its own Claude Enterprise organization linked under one parent. Yusuf, on the central IT team, planned to collect a separate key from every subsidiary just to see their Plugin release histories.

One key can cover them. With a `read:org_audit` or `read:compliance_org_data` key created for all of a parent organization's linked organizations, the `organization_id` query parameter of List Plugin Versions (Anthropic's Plugins API) selects a child organization to read instead of the one the key was created in. The value is the organization's UUID or its `org_`-prefixed ID.

```bash
curl "https://api.anthropic.com/v1/organizations/plugins/$PLUGIN_ID/versions?organization_id=$CHILD_ORG_ID" \
    -H 'anthropic-version: 2026-10-21' \
    -H "Authorization: Bearer $ANTHROPIC_API_KEY"
```

The organization must be a child of the key's parent and have the Plugins API available. The `read:compliance_org_data` scope is accepted only while the Compliance API is enabled.